The Marketplace Publishing & ISV Guide is a use-case document in the partner-built Zoom plugin, a Claude plugin kept in the anthropics/knowledge-work-plugins repository on GitHub. It sits among the use cases of the plugin's `general` skill. Its subject is building and publishing apps on the Zoom App Marketplace for multiple customers, and it covers multi-tenant applications, the handling of multiple customer accounts, and the app review process. Three skills are listed as needed: `general` for app configuration, `zoom-rest-api` for multi-tenant API calls, and `webhooks` for per-customer event handling.